# True or false: six claims about Claude Platform

Decide on each statement before reading the verdict.

**1. "Calling tools on a remote MCP server requires running my own MCP client."**
False. The MCP connector connects Claude to remote MCP servers and lets it call their tools, with no client for the developer to run.

**2. "Effort sets the format of the response."**
False. Effort is about quantity: it controls how many tokens Claude spends on a response. Thoroughness is what gets traded for token efficiency.

**3. "Claude can analyze a chart that I send as an image."**
True. The vision feature lets Claude read and analyze images sent to it.

**4. "Amazon Bedrock and Claude Platform on AWS are two names for one service."**
False. Both let a customer keep an existing account and billing, but the operators differ. AWS operates Amazon Bedrock, inside the AWS security boundary. Anthropic operates Claude Platform on AWS, and the billing goes through AWS Marketplace.

**5. "Google is the only possible operator of Claude Models on Google Cloud."**
False. The operator is Anthropic or Google. Billing is through Google Cloud.

**6. "An Azure customer can pay for Claude through the Azure Marketplace."**
True. Microsoft Foundry offers Claude on Azure-native endpoints and bills through the Azure Marketplace.

**Scoring.** Claims 3 and 6 are the true ones. A miss on 1 to 3 points to the feature definitions, and a miss on 4 to 6 points to who operates and who bills each cloud offering.